`workspace_id` is the path parameter of the Claude API's Create Workspace Member endpoint, the call that adds a user to a Workspace. It is a string holding the ID of the Workspace that receives the new member. The value goes into the URL and is not one of the request body's parameters:

```
POST /v1/organizations/workspaces/{workspace_id}/members
```

An example of such an ID is `wrkspc_01AbCdEfGhJkLmNpQrStUvWx`.